A release engineer has a shell script that continues an earlier Claude Code conversation using an identifier she copied into a notes file. One morning the script stops at that step, and the terminal shows:

```text
No conversation found with session ID: <session-id>
```

Claude Code reports this when the ID given to `claude --resume <session-id>` matches no saved transcript, the stored record of a past session. After printing the message it exits with code 1. The common causes are a mistyped ID, a transcript deleted after the retention period (30 days by default), a session that ran on a different machine, and two copied transcripts that share one ID. Since she copied the ID by hand, comparing it with the original is a reasonable place to begin.